`workspace_policy_violation` is an error code that the Claude API's Create Workspace endpoint (`POST /v1/organizations/workspaces`) returns with HTTP status 400. It means the request breaks the organization's Workspace Policy. The error's message identifies the rule that was broken. An organization admin is able to see the policy and change it in the Console.